**Q: We just moved from Console to Claude Enterprise. I ran /login in Claude Code and it worked, but finance says my usage still shows up on the Console bill. How is that possible?**

A leftover Console credential on your machine is the likely cause. When `ANTHROPIC_API_KEY` or `ANTHROPIC_AUTH_TOKEN` is still set as an environment variable, or an `apiKeyHelper` setting is still configured, it silently takes precedence over the new login. Claude Code's `/login` looks successful, yet usage keeps billing to the old Console organization.

Look for those two variables in your shell profiles, dotfiles and CI configs, and delete any `apiKeyHelper` setting. This cleanup belongs before the Enterprise login, so clear them first and then log in again. Leave credentials that CI pipelines depend on in place until CI has a working replacement.